Before applying a configuration change, a developer at a translation agency reviews one last item. She has added a route named `auth` to the agency's MCP tunnel so that Claude Enterprise can reach the private login server behind a glossary MCP server, and she wonders whether the tunnel's proxy needs a new certificate.

A new route creates a new tunnel hostname, such as `https://auth.abc123.tunnel.anthropic.com`, and the proxy's server certificate has to cover it. The answer depends on the kind of certificate in use.

A wildcard certificate, such as the one from the setup component, already covers the new hostname, and nothing more is needed. Any other kind must be renewed with a certificate that also covers the new hostname. If the agency's certificate isn't a wildcard, she renews it, then applies the change to the running tunnel stack.